**A computer tool compiles but is turned off**

If a tool in your desktop driver builds without errors yet is not enabled in the request, check how it is declared. The Anthropic TypeScript SDK recognizes only methods on a `BetaAbstractComputerToolset20260801` subclass, the beta computer toolset base class. An arrow function assigned to a class field goes unnoticed and is treated like a tool that was never overridden, which means it reaches the API as `enabled: false`.

```ts
// method form, which is detected
protected override async type_(ctx: BetaToolsetCallContext, input: BetaComputerTypeInput) {
  await this.backend.type(input.text);
}
```